AI Fluency for Scientists (beta) on Claude Academy is divided into short lessons. Each of its 40 lessons takes between 2 and 7 minutes. Most of them are hands-on exercises carried out in Claude, so a learner spends much of the course trying things directly. The lesson "Come up with starting use cases for AI", for example, is listed at 5 minutes.